The write-spec skill in Anthropic's product-management plugin names six qualities of a good user story. It is Independent, meaning it can be developed and delivered on its own, and Negotiable, meaning details can be discussed because the story is not a contract. It is Valuable to the user, not just the team, and Estimable, so the team can roughly estimate the effort. It is Small enough to complete in one sprint or iteration, and Testable, with a clear way to verify that it works.